"Claude says the schedule file is ready, but where did it go?" A developer building a shift planner for a bakery has Claude build the weekly rota with the code execution tool, and has been copying rows out of the reply text by hand.

The generated file is available through the Files API. When skills or the code execution tool create a file, the Messages response that created it includes the new `file_id` inside a `bash_code_execution_tool_result` content block. The planner reads the ID from that block and passes it to the download call in the Python SDK:

```python
file_content = client.files.download(file_id)

file_content.write_to_file("downloaded_file.txt")
```

The first line fetches the content and the second writes it to local disk. This works because a tool generated the rota. The staff availability sheet that the developer uploaded cannot be downloaded, and requesting it returns a 400 error.